How capable does the model need to be, and how much will it cost? Those two questions come up when a developer copies a quickstart program for the Claude API, such as the Rust SDK sample that calls `.model(Model::ClaudeOpus5_6)`, and wonders whether another Claude model suits the project better. Claude Platform answers both in a single reference that compares Claude models by capability and by cost. That reference is the Models overview.